**Five wrong assumptions about the Claude API Rust SDK**

Newcomers to the `anthropic` crate, Anthropic's Rust SDK for the Claude API, tend to guess at its shape. The crate is in beta, so a minor release can change its interface. The five guesses below are wrong.

*"One messages client handles everything."* Ordinary requests go through `client.messages()`. Requests that use beta features go through `client.beta().messages()`, which takes the types in `anthropic::types::beta::messages`.

*"Every beta type starts with `Beta`."* Most do, including `BetaMessageParam` and `BetaFallbacksParam`. The request type is the exception: it is called `MessageCreateParams` in both modules. A beta call needs the one imported from `anthropic::types::beta::messages`, and the one in `anthropic::types::messages` is the wrong import for it.

*"Filling in a beta field switches the beta on."* The SDK does not look at the fields to work out which headers to send. A request with `.fallbacks(...)` and nothing else carries no beta header. Each beta feature needs its own `add_beta()` call naming that feature.

*"Effort is an option of the thinking config."* Two setters on `MessageCreateParams` are involved, and the settings accepted vary by model:

```rust
use anthropic::types::messages::{EffortLevel, OutputConfig, ThinkingConfigAdaptive};

let params = params
    .thinking(ThinkingConfigAdaptive::new())
    .output_config(OutputConfig::new().effort(EffortLevel::High));
```

*"`CacheControl::ephemeral()` is the only cache control value."* That call is the usual way to mark content for prompt caching. When the cache entry should have a one-hour time to live (TTL), the value to pass is `CacheControlEphemeral::new().ttl(CacheControlEphemeralTtl::OneHour)`.